What does this speed-up sacrifice, and by which route was it measured? A user scanning the report of a measured search, in which many latency changes to a Claude API workload were compared on an eval, may ask both questions about a row of the options table. The first applies when the lever is a trade, and the second concerns where the row's numbers came from. Both answers are written in the table's final column, Note.